**Four settings with nearly identical names**

Jonas clones his team's repository, which defines a shared server in its `.mcp.json` file. Claude Code shows the server as awaiting approval. He spots `enabledMcpServers` in `~/.claude.json`, adds the server's name, and nothing changes.

He has confused two unrelated pairs of Claude Code settings for Model Context Protocol (MCP) servers:

- `disabledMcpServers` and `enabledMcpServers` record the on/off toggles from the `/mcp` panel, per project, in `~/.claude.json`. `enabledMcpServers` applies only to built-in servers that default to off.
- `enabledMcpjsonServers` and `disabledMcpjsonServers`, with `json` in the name, control approval of servers defined in a project's `.mcp.json` file.

Approval belongs to the second pair. An `enabledMcpjsonServers` entry committed in the project's `.claude/settings.json` is ignored until Jonas runs `claude` in the folder and accepts the workspace trust dialog.